**I've been scripting against the Claude API with the `ant` CLI on my laptop, and `ant auth login` works great. Now I want the same scripts to run in our CI pipeline. Do I just run the login there too?**

No. `ant auth login` is an interactive sign-in, and it's meant for local development and for scripts that you run on your own machine. A CI pipeline is a non-interactive workload, as are servers and containers. For all three, authenticate with Workload Identity Federation, which is another credential source that the `ant` CLI supports. Keep using `ant auth login` on the laptop, and set up Workload Identity Federation for the pipeline.